**Q: This one's driving me a bit mad. My Zoom App starts camera mode, I draw an image on the very next line, and nothing appears. No error either. What am I missing?**

You are probably drawing before the embedded browser is ready. Zoom Apps SDK camera mode uses CEF (Chromium Embedded Framework), which takes time to initialize, and drawing too early fails silently. The camera mode guide in the Zoom plugin of Anthropic's knowledge-work-plugins repository labels this race condition critical. Its quick start waits for CEF by placing the draw calls inside an `onRenderedAppOpened` handler:

```javascript
await zoomSdk.runRenderingContext({ view: 'camera' });

zoomSdk.addEventListener('onRenderedAppOpened', async () => {
  await zoomSdk.drawImage({
    imageData,
    x: 0, y: 0,
    zIndex: 2
  });
});
```

Here `imageData` is the overlay image you prepared from a canvas.